**`ZOOM_SDK_KEY` and `ZOOM_SDK_SECRET` in the Cobrowse SDK skill**

`ZOOM_SDK_KEY` and `ZOOM_SDK_SECRET` are the two required `.env` keys that the Zoom plugin's Cobrowse SDK skill lists for the Zoom Cobrowse SDK. The plugin lives at `partner-built/zoom-plugin` in the `anthropics/knowledge-work-plugins` GitHub repository and helps with planning, building and debugging Zoom integrations. Each key has its own job: `ZOOM_SDK_KEY` is used for SDK identity, while `ZOOM_SDK_SECRET` is used for SDK auth signing. Both are marked "Yes" in the Required column of the skill's table of standard `.env` keys.